Building a deck or a financial model is a larger task, and it takes more model turns and more background work. An agent's background checks on a user's connected accounts count toward usage limits as well. Anthropic points to both in explaining that Claude Duet, its proactive agent app, spends limits differently than a typical conversation. The limits it draws on are the same plan limits that the rest of Claude uses.